An undescribed practice is one that AI cannot serve, and standards that were never made explicit cannot be used to evaluate output. For a creator, this means two pieces of groundwork: putting the practice into words and spelling out the standards that work will be checked against. The point comes from the Claude Academy course "AI Fluency for Creative Work", where it is one of the key takeaways on Description and Discernment.